An old shipping portal offers no way in except its on-screen forms, so a small importer has an agent fill them out by operating the computer. The agent was built on Claude Opus 4.6, and its requests still declare the tool version from that build.

This capability is computer use, and Claude Opus 5.6 requires a specific declaration for it: the `computer_toolset_20260801` toolset. A Messages API request that declares an earlier tool version can return a 400 error.

Swapping the name is only part of the job. For code migrating from Claude Opus 5, 4.8, 4.7, 4.6, 4.5 or 4.1, or from Claude Sonnet 5, the toolset also changes the agent loop, the application code that repeatedly calls the model and handles its tool calls. The importer's developer therefore updates the loop along with the declaration.